Omar, a lab technician, repeats the same clicks in a desktop program that has no command-line interface, so he can't script it. Computer use, a feature of the Code tab in Claude Desktop, fits this job: Claude opens apps, controls the screen, and works on the machine as a person would. It is available on macOS 14 or later and Windows for Pro, Max, and Ultra plans, and in public beta for Team and Enterprise plans.

Omar should weigh the risk first. Claude Code's sandboxed Bash tool is contained in a sandbox, whereas computer use operates on his real desktop and can reach whatever he approves. Claude checks each action and flags potential prompt injection from on-screen content, but the trust boundary differs. Anthropic's computer use safety guide has best practices: https://support.claude.com/en/articles/14128542.